Model choice at Carvana varied by workflow when Anthropic wrote its case study of the company: teams picked Opus, Sonnet, or Haiku depending on what each job needed. Opus 5 was then the default model in Claude Tag, and Carvana judged it very well-suited to the range of tasks sent through Tag. The company's testing of Claude models for coding and other complex, multi-step work went back to Sonnet 3.5 and was carried out by an internal group known as the Pathfinders.